Debug logging is an option in Claude Desktop settings that helps with debugging a desktop extension, the single-click package for a local MCP (Model Context Protocol) server. A developer enables it and then checks the extension logs, which are found in the Extensions settings panel. For troubleshooting that is specific to the protocol, the MCP debugging guide is the further resource.